**A former teammate set up our MCP tunnel in claude.ai ages ago. How can I tell whether it's one of the old research preview ones?**

Open the tunnel's page in claude.ai and look for three signs. A research preview tunnel's page displays a **Beta** badge, or it shows **Beta token**, or it lacks a **Connect tokens** section. Any one of these marks the tunnel as a research preview tunnel, so a missing Connect tokens section counts even when you see no badge.

The check matters if you plan to add another MCP server to the tunnel in Claude Enterprise. For a research preview tunnel, read Anthropic's "Upgrading from research preview" guidance before you add the server's route or connector.